After a hackathon, an esports company scripts the removal of throwaway team projects. One call returns a 503, and the script reports the project as fully intact:

```json
{
  "error": {
    "type": "overloaded_error",
    "message": "The delete was not run, and nothing was deleted.",
    "details": {"error_code": "deletion_not_run"}
  }
}
```

That report may overstate things. The Compliance API returns `deletion_not_run` in `error.details.error_code` when one of these deletes could not run:

- `DELETE /v1/compliance/apps/projects/{project_id}` on a project in the new projects experience
- `DELETE /v1/compliance/apps/chats/files/{claude_file_id}` on one of its files

"Nothing was deleted" describes this request only. An earlier request for the same project might have deleted some of its sessions, so the script should report only that this call deleted nothing. The `x-should-retry` response header then says whether another attempt is worthwhile.